# Briefing: getting a server up while sandboxes stay down

Sandboxes come last when self-hosted Claude Managed Agents returns to a database backup. Ahead of them are three steps in a fixed sequence:

1. Start the old release's server by itself.
2. Redo the changes that were made after the backup.
3. Copy out the `/workspace` files that you want to keep.

Holding the sandboxes back gives you time to correct the restored records. One version check applies to both Kubernetes and Docker Compose: an old release earlier than 0.16.0 uses earlier service and command names, and you need those names from step 1 on.

**With Kubernetes,** step 1 means the server chart only. Change to the old archive's top directory and run:

```bash
helm upgrade cma-server kubernetes/server/chart --namespace cma-server -f cma-server-values.yaml --wait
```

Autoscaling is the exception. This usual upgrade doesn't start stopped servers in that setup, so follow the two steps for autoscaled servers.

Step 2 requires a connection. With the server's Deployment name in `$server`, forward port 8400 and leave the command running:

```bash
kubectl -n cma-server port-forward --address 127.0.0.1 svc/$server 8400:8400
```

Point your client at the server in a second terminal, and keep working in that terminal afterward.

**With Docker Compose,** step 1 names a single service:

```bash
docker compose up --build -d cma-server
```

Stacks that use `docker-compose.scale.yml` add `lb` at the end of that command, which starts the load balancer as well.